**The `budget_tokens` upper bound on older Claude models**

`budget_tokens` sets the extended thinking budget on Opus 4.6 and earlier Claude models, and its value has to be smaller than the request's `max_tokens`. Breaking this rule is a common validation mistake on the Claude API:

```
# Wrong: budget_tokens must be < max_tokens
thinking: budget_tokens=10000, max_tokens=1000  -> Error!

# Correct
thinking: budget_tokens=10000, max_tokens=16000
```

Newer models such as Claude Opus 5.5 and Claude Haiku 5.5 return 400 for `thinking: {type: "enabled", budget_tokens: N}` at any value.